**Q: Project scaffolded with `/new-sdk-app`. How do I run it?**

That depends on the language. The `/new-sdk-app` command, part of the Agent SDK Development Plugin (`agent-sdk-dev`) in `anthropics/claude-plugins-official`, directs Claude to explain two things once setup is complete and verified: how to set your API key and how to run the new Claude Agent SDK agent.

For TypeScript, it gives two options:

```bash
npm start
```

```bash
node --loader ts-node/esm index.ts
```

For Python, it gives one:

```bash
python main.py
```

As for the key, the command's setup plan includes a `.env.example` file containing `ANTHROPIC_API_KEY=your_api_key_here` and an explanation of how to get a key from https://console.anthropic.com/.